Create-once, use-many-times is the model behind the Claude Files API. The content goes to Anthropic's secure storage a single time and receives a unique `file_id`, and each later request carries that ID instead of a fresh copy of the content. This makes the Files API the fit whenever the same document or image is needed across many Claude API requests. Two properties come with it: an uploaded file is accessible to the entire workspace, and it stays stored until it is explicitly deleted or reaches its configured expiration.